**Q: I granted Claude apps gateway's IAM role access to the Bedrock inference profiles. That should be enough, shouldn't it?**

It isn't. The Amazon Bedrock policy for Claude apps gateway has to cover two kinds of ARN: the cross-region inference profiles and the foundation models underneath them. For a US region, the AWS example's policy statement looks like this:

```json
"Action": ["bedrock:InvokeModel", "bedrock:InvokeModelWithResponseStream", "bedrock:CountTokens"],
"Resource": [
  "arn:aws:bedrock:${AWS_REGION}:${ACCOUNT_ID}:inference-profile/us.anthropic.*",
  "arn:aws:bedrock:*::foundation-model/anthropic.*"
]
```

`AWS_REGION` and `ACCOUNT_ID` are shell variables filled in when the file is written. The `us.anthropic.*` prefix matches the gateway's built-in model catalog. In a non-US region, add a `models:` block with that geography's inference-profile IDs and change the ARN prefix in the policy to match.